**When a Claude Code plugin's `commands/` folder is skipped**

A plugin author might notice that a default component folder, `commands/` for example, has no effect. One cause is that `plugin.json` sets the key matching that folder, so the folder is ignored. As of version 2.1.140, released May 12, 2026, Claude Code reported the case with a warning, which you could find by running `/plugin`, `/doctor` or `claude plugin list`.